**I'm new to Claude Code in VS Code. Can Claude see what I just ran in the terminal, or do I have to paste the output in?**

Claude Code 2.1.345 added tools to VS Code that let Claude see your recent terminal commands together with their output, so it can get at them without pasting. The same release added a tool that lets Claude list your open tabs.

You stay in control of both through permission rules. A rule can make each tool ask you before it's used, or it can turn that tool off entirely.